**We're packaging the self-hosted Agent Proxy in a very slim container image. Does it need root certificates in there?**

It does. The proxy relies on its machine's trusted certificates to verify both the Anthropic API and the hosts that your sessions call, so even a minimal container image must include CA (certificate authority) certificates. The proxy also honors the `SSL_CERT_FILE` and `SSL_CERT_DIR` environment variables. If your sessions call a host whose certificate comes from a private CA and the proxy runs in a pod, add that CA to the image's trust store as well.